**Q: Surely a timestamp that changes on every request wrecks prompt caching? How does the Claude Cookbook latency recipe get away with it?**

Placement is the answer. In the Python recipe "Multi-agent teams under latency pressure and budgets", the clock line, for example `[elapsed 252s]`, is appended at the tail of the conversation, at the end of the newest user message. Everything before it is therefore normally still a cache hit on the next Messages API call. Caching itself is switched on with the top-level `cache_control` on the request, which enables automatic prompt caching. That matters for these agents because their histories fill up with tool results as a run goes on.